**Hi, new to this skill. Monte Carlo runs can take ages, so how long is the trial simulation allowed to run, and how does the agent keep it from getting cut off?**

The simulation brief in Anthropic's Clinical Trial Forecast skill sets a limit of under 60 minutes, end to end, for this command, where `{{n_sims}}` is the number of simulations:

```
python3 simulate.py --n-sims {{n_sims}} --seed 1 --out results.json
```

A run that would take longer has to be split into pieces, with each piece writing its own file. To avoid being cut off, the agent starts the run in the background with bg.py. That is needed because the agent's bash tool stops any single command after about 5 minutes.